**Create Skill Version on Microsoft Foundry**

On Microsoft Foundry, Create Skill Version lives at `https://$ANTHROPIC_FOUNDRY_RESOURCE.services.ai.azure.com/anthropic/v1/skills/$SKILL_ID/versions`. The request posts `files[]` form data to create a new version of the skill. This example authenticates with an `api-key` header instead of an `Authorization: Bearer` header.

```bash
curl https://$ANTHROPIC_FOUNDRY_RESOURCE.services.ai.azure.com/anthropic/v1/skills/$SKILL_ID/versions \
    -H 'Content-Type: multipart/form-data' \
    -H 'anthropic-version: 2026-10-21' \
    -H "api-key: $ANTHROPIC_FOUNDRY_API_KEY" \
    -F 'files[]=@/path/to/file'
```